# Worked example: filling in the summary of a hillclimb report

Suppose a team has compared a baseline against a variant `v1` using the hillclimb eval report tooling, grading on a metric whose id is `accuracy`. They want the top-line result to be clear in `report.html`. The place for it is the optional `summary` object in `state.json`, the JSON file that the renderer reads.

```ts
summary?: {
  narrative?:   string,
  best_variant?: string,
  headline_metric?: string,
  test?:  SplitScore,
  val?:   SplitScore,
  train?: SplitScore,
}
```

Since `v1` won, `best_variant` is set to `"v1"`. The field holds a variant id, matching an entry in `variants`.

Next come the scores. Each of `test`, `val` and `train` is an optional `SplitScore`, the score for one split of the eval set. The `test` score is the headline and appears with confidence interval (CI) bars. All three were computed over `accuracy`, so `headline_metric` is `"accuracy"`. That id also supplies the title of the score-by-split chart.

The `narrative` is markdown authored by the model as a running executive summary. It gets rewritten after every round and is eventually finalized as a 4-part summary.

To explain how `accuracy` is judged, the team adds `metrics_md`, a free-text markdown rubric. This field sits at the top level of the state, outside `summary`, as does the optional `perf_fields` array that selects which runtime fields are surfaced. They omit `perf_fields`, so the default set applies.